**Returning machine-readable JSON from a tool**

When the result of a Claude Agent SDK custom tool should come as machine-readable data and not only as text blocks, the handler can attach a JSON object to what it returns. That object does not replace the required `content` array; the two travel together. The optional field that carries the JSON object is `structuredContent`, shown here in a TypeScript result.

```typescript
const result = {
  content: [{ type: "text", text: "Temperature: 62°F" }],
  structuredContent: { temperature: 62 }
};
```